**We're still on claude-sonnet-4-6. I figure message threads need a 5-series model, so we'd have to upgrade first?**

No upgrade is needed, because `claude-sonnet-4-6` is supported. Message threads are the Messages API beta (header `message-threads-2026-08-12`) that lets later turns send only new messages. These models support them:

- **Sonnet:** `claude-sonnet-5-6`, `claude-sonnet-5-5`, `claude-sonnet-5`, `claude-sonnet-4-6`
- **Opus:** `claude-opus-5-6`, `claude-opus-5-5`, `claude-opus-5`, `claude-opus-4-8`, `claude-opus-4-7`, `claude-opus-4-6`, `claude-opus-4-5-20251101`
- **Haiku:** `claude-haiku-5-5`, `claude-haiku-4-5-20251001`
- **Fable:** `claude-fable-5-2`, `claude-fable-5-1`, `claude-fable-5`
- **Mythos:** `claude-mythos-5-2`, `claude-mythos-5-1`, `claude-mythos-5`, `claude-mythos-preview`

As the list shows, several 4-series models qualify alongside the 5-series ones.